Claude Opus 4.7 is the model that introduced the tokenizer now used by Claude Fable 5.2, Claude Mythos 5.2, Claude Fable 5.1, Claude Mythos 5.1, Claude Fable 5 and Claude Mythos 5. A tokenizer determines how text is divided into tokens, so sharing one means that a prompt counts the same on all six. A result from the token counting endpoint (`messages/count_tokens`) for `claude-mythos-5` therefore also holds for `claude-fable-5-1` and the other four. It does not hold for models before Claude Opus 4.7, where counts are lower.